A travel-booking company already lets its `support` namespace call Claude from a self-managed Kubernetes cluster. Now the itinerary team, working in the `itineraries` namespace, wants access too, and someone proposes stretching the existing wildcard until it covers both.

With Workload Identity Federation (WIF), a federation rule matches a pod's service account token and maps it to an Anthropic service account. The recommended layout is a distinct rule and a distinct Anthropic service account for each namespace, rather than one widened rule. Widening is risky: `system:serviceaccount:*` matches every service account in the cluster, so any pod could obtain a federated Anthropic token.

The company keeps two narrow rules. One sets `subject_prefix` to `system:serviceaccount:support:agent`, the other to `system:serviceaccount:itineraries:planner`, and each targets its own `svac_...` ID and requires an `audience`. Every pod receives its own rule's `fdrl_...` ID in `ANTHROPIC_FEDERATION_RULE_ID` and its service account's ID in `ANTHROPIC_SERVICE_ACCOUNT_ID`.